**From a few PRs at a time to dozens of directed models**

One or a few pull requests at a time was once the limit for models in Block's migrations, and coordination fell to people. In the arrangement that Block's Bradley Axen outlined in October 2026, file edits, test runs and other individual tasks went to as many as dozens of smaller, more cost-effective models such as Opus or Sonnet. Above them sat a model that worked across many sessions on data models, API specs and algorithms, steered by a human engineer. That directing model was Claude Fable 5.